Giving every security signal equal analytical depth and equal quality of outcome, whichever vendor produced it, is the goal that CPTO Dustin Hillard described in a Claude customer case study. Toward that end, his company's platform is being extended so that it can take in data from, and respond through, whatever security technology a customer operates. The platform is Atlas, built on Claude by the managed detection and response provider eSentire.